Seven days is how far back one Claude Managed Agents template looks when no other period is specified. Within that span it is instructed to find posts on a chosen topic from Hacker News, lobste.rs and arXiv, plus well-known substacks and the blogs of Anthropic, DeepMind and OpenAI. The period is called the lookback window, and with the topic it makes up the two inputs of the Field monitor agent.